**Three monitor sizes at a ski rental chain**

Each shop in a ski rental chain has a different monitor, so the developer of its booking agent looks up the resolution and sends it with every request. After a switch to `computer_toolset_20260801`, the toolset version of Claude's computer use tool, each of those requests to the Claude API fails with an `invalid_request_error`.

The entry rejects `display_width_px`, `display_height_px` and `display_number`, which come from earlier tool versions. They have no job left, because Claude's coordinates are always in the pixel space of the screenshots that the application returns. All three should be removed, so one entry serves every shop:

```json
{ "type": "computer_toolset_20260801" }
```

One duty stays with the application. If it scales screenshots down before returning them, it must scale Claude's coordinates back up before applying them to the real display.